A finished trade study needs to show how the options scored, how stable the ranking is, what is recommended, and what was disqualified. Four deliverables cover this: a scored comparison table; a sensitivity analysis giving flip points, the most decision-sensitive criterion and regime-by-regime winners; a decision memo; and a constraint compliance summary naming the requirement each disqualified option broke. Together they are the output of the Claude for Manufacturing skill `trade-study-report`.